Claude's role in The Cube, Cox Communications' six-layer set of data and AI-generated inferences about customer behavior, is to supply the layer above classic machine learning, according to Cox's Head of AI, Eric Pace. A classic model gives a churn prediction, meaning a forecast of customers leaving. In a June 25, 2026 Q&A with Anthropic, Pace said the added layer extends that prediction, makes it situational and context-aware, and lays out all the situations in which Cox needs to treat the churn.